Seven directories and one configuration file make up the root level of a sample Claude Code plugin alongside its manifest folder: `commands/`, `agents/`, `skills/`, `hooks/`, `servers/`, `lib/`, `config/` and `.mcp.json`. The manifest, `plugin.json`, is the only file inside `.claude-plugin/`. This layout belongs to enterprise-devops, the made-up plugin in the advanced example of plugin-dev's plugin-structure skill in Anthropic's anthropics/claude-plugins-official repository.